**`CLAUDE_CODE_MCP_AUTO_BACKGROUND_MS` (Claude Code environment variable)**

`CLAUDE_CODE_MCP_AUTO_BACKGROUND_MS` sets the elapsed time, in milliseconds, before a still-running MCP tool call in Claude Code moves to a background task. The default is 120000, or 2 minutes. A value of `0` turns automatic backgrounding off, and in an interactive terminal session it also makes Claude wait for MCP tasks. The variable requires Claude Code v2.1.212 or later.

```bash
export CLAUDE_CODE_MCP_AUTO_BACKGROUND_MS="300000"
claude
```